Order totals at an online bookshop keep coming out too high because staff test purchases and fraudulent orders get counted. The operations manager wants them left out by default, except when someone is studying fraud.

The Standard Filters part of the data-context-extractor skill's template, in the data plugin of Anthropic's anthropics/knowledge-work-plugins repository, fits this need. It instructs the generated data analysis skill: "Always apply these filters unless explicitly told otherwise".

```sql
-- Exclude test/internal data
WHERE [TEST_FLAG_COLUMN] = FALSE
  AND [INTERNAL_FLAG_COLUMN] = FALSE

-- Exclude invalid/fraud
  AND [STATUS_COLUMN] != '[EXCLUDED_STATUS]'
```

The two flag conditions drop test and internal data, and the status condition drops invalid or fraudulent records. Exceptions go in a "When to override" list, each written as `[SCENARIO_1]: Include [NORMALLY_EXCLUDED] when [CONDITION]`. The bookshop's fraud review would be one such scenario.